Rafael maintains a dashboard for a shipping company that lists each access change his scripts request. He wants to know which fields he can parse after asking to take a service account out of a workspace.

A successful call to the Claude API's Remove Workspace From Service Account endpoint (`DELETE /v1/organizations/service_accounts/{service_account_id}/workspaces/{workspace_id}`) returns a JSON object with three fields, shown here with placeholder values:

```json
{
  "service_account_id": "service_account_id",
  "type": "service_account_workspace_member_deleted",
  "workspace_id": "workspace_id"
}
```

`type` is `"service_account_workspace_member_deleted"`. `service_account_id` is the tagged service account ID (`svac_...`) named in the delete request, and `workspace_id` is the tagged workspace ID (`wrkspc_...`) named in it. Since removal is idempotent and a delete of the implicit default-workspace membership is a no-op that still returns 200, Rafael should label these entries as requests answered, not as proof that a membership changed.